**Migration ticket: moving from Amazon Bedrock to Amazon Bedrock (bedrock-runtime)**

*Scope.* The order-summary service calls Claude through the Messages API on Amazon Bedrock, and the team is weighing a move to Amazon Bedrock (bedrock-runtime). This ticket checks the effect on OpenTelemetry (OTel) support. OTel is the vendor-neutral standard that records a request as a trace, made of steps called spans.

*Finding 1: API coverage stays the same.* Both Bedrock offerings have OpenTelemetry available for the Messages API on all models. Neither has an entry for Managed Agents, the API that runs agent sessions. The move gains and loses nothing in the list of traceable APIs.

*Finding 2: the model is not a constraint.* OpenTelemetry is available on every Claude model. If the team changes models during the migration, tracing gives no reason to prefer one over another.

*Finding 3: the agent roadmap points to a third option.* Next quarter's plan includes Managed Agents sessions, which we want traced. AWS has three options, and they compare like this:

| AWS option | Messages API | Managed Agents |
| --- | --- | --- |
| Amazon Bedrock | Available, all models | No entry |
| Amazon Bedrock (bedrock-runtime) | Available, all models | No entry |
| Claude Platform on AWS | Available, all models | Available, all models |

Claude Platform on AWS is the only one of the three that covers Managed Agents. Its OpenTelemetry coverage is identical to the Claude API's: both APIs, every model.

*Outcome.* Decide the Bedrock move on grounds other than tracing coverage. Open a separate ticket to evaluate Claude Platform on AWS for the Managed Agents work.